Standard speed is what a Claude Code user on Google Cloud gets if Google Cloud refuses the faster setting. Claude Code itself makes the switch, falling back once the refusal occurs. The setting that can be refused is fast mode, which Anthropic's changelog listed on November 10, 2026 as supported on Google Cloud with Claude Fable 5.2.